A release engineer, Ben, already has a shell script that validates files the same way every time. He wants his plugin to run that exact script instead of relying on a written instruction.

The create-cowork-plugin component schemas in Anthropic's anthropics/knowledge-work-plugins repository describe command-based hooks for deterministic checks. Hooks are actions tied to events and defined in `hooks/hooks.json`; the command-based type runs a shell command:

```json
{
  "type": "command",
  "command": "bash ${CLAUDE_PLUGIN_ROOT}/hooks/scripts/validate.sh",
  "timeout": 60
}
```

`${CLAUDE_PLUGIN_ROOT}` stands for the plugin directory, so Ben places his script at `hooks/scripts/validate.sh` inside the plugin. The example sets `"type"` to `"command"` and `"timeout"` to 60. The other hook type, prompt-based, is the one recommended for complex logic, while Ben's fixed check suits the command type.